# Test plan for a job that builds a named project cost report

**System under test.** A job that requests Claude Enterprise cost from the Usage and Cost Analytics API, grouped by claude.ai project and by the project tag `cost_code` (a label on each project), and then adds project names. Both groupings are in beta and need access to project tags.

**Fixture.** One month with four rows: Market analysis, `CC-4410`, $864; no project and no value, $500; Contract review, `CC-4410`, $300; Office move, no value, $150.

**Test 1: grouping by tag only.** Remove `claude_project_id` from `group_by`. Expect one total per tag value: $1,164 for `CC-4410` and $650 for `null`.

**Test 2: grouping by project only.** Remove `tags.claude_project[cost_code]` instead. Expect one total per project.

**Test 3: reconciliation.** Remove both values. Expect a single row for the whole range. The sum of `amount` over all grouped rows, from every page, must match it apart from rounding in the last few decimal places. For the fixture that is $1,814.

**Test 4: lookup dates.** For November 2026, the name lookup must send `starting_date=2026-11-01` and `ending_date=2026-12-01`, because the end date is exclusive. The job matches each row's `claude_project_id` to a `project_id` and reads `project_name`.

**Test 5: endpoint routing.** An ID starting with `chan_`, which marks the new projects experience, must go to Get Project Usage in the Claude Enterprise Analytics API. A `claude_proj_` ID must go to Get Chat Project Usage. Both calls use the report's Analytics API key.

**Test 6: missing name.** Either endpoint can leave a project without a name, and the job must keep that row.

**Test 7: upgraded project.** A project upgraded to the new projects experience can be listed under two IDs, so the job must accept two rows for it.